**Part of our stack is on Google Cloud. Can Claude agents run on a schedule there, and what happens to the transcript after each run?**

They can. Managed Agents scheduled deployments, which start agent sessions on a cron schedule, are available on Claude Models on Google Cloud (Anthropic managed). They are also offered on the Claude API and Claude Platform on AWS, and the status is beta on all three.

Each run creates a session, and sessions are stateful resources, so a transcript persists until you delete it. The feature is not eligible for zero data retention (ZDR). The single exception is self-hosted Managed Agents under Legacy ZDR.